**Finding which biological processes dominate in each condition**

Long lists of differentially expressed genes do not show at a glance which biological processes stand out in one condition compared with another. Answering that question calls for pathway enrichment analysis, which looks for the pathways or sets of genes enriched in each sample group, along with visuals such as a heatmap of expression patterns. Given the uploaded datasets, Claude carries out this work: inspecting the data, running the enrichment analysis, drawing the visualizations, and naming the key processes for each condition.